**Timeline: Claude for Small Business training, summer through November**

This is the schedule Anthropic announced with the fall release of Claude for Small Business, its connectors and workflows for business owners.

**Summer.** Tenex and Anthropic hosted dedicated "Train the Trainer" events in San Francisco and New York City. Those trained there are the Approved Claude SMB Trainers.

**The week of the announcement.** The Claude SMB Tour returned with Anthropic's partner Tenex. The fall leg consists of free half-day workshops in Boston, Pittsburgh, Detroit, Minneapolis, Phoenix, Memphis, Savannah, Bentonville, Tampa, and Raleigh.

**The weeks after.** Anthropic said it would announce community-run Claude workshops, hosted by the Approved Claude SMB Trainers.

**Late September through November.** In the Claude for Small Business partner webinar series, 14 technology partners would each host one free, live webinar about their own connector. A session covers three things: what the connector can do inside Claude, how data moves between the tool and Claude, and a workflow that attendees run live before the session ends. The announced dates were:

| Date | Host |
|---|---|
| Sept. 25 | Notion |
| Oct. 1 | RingCentral |
| Oct. 8 | Zoom |
| Oct. 12 | monday.com |
| Oct. 13 | Expensify |
| Oct. 15 | Apollo |
| Oct. 20 | HubSpot |
| Oct. 21 | Gusto |
| Oct. 22 | Zapier |
| Oct. 27 | Xero |
| Oct. 28 | Clay |
| Oct. 29 | TikTok |
| Nov. 5 | Alignable |
| Nov. 17 | Atlassian |

Anthropic said it would add more webinars in the following weeks.